Ideally, each automatic summary in a long Claude conversation causes just one new cache write, for the summary itself, while the system prompt keeps being read from cache. That is not what happens if the system prompt shares its caching with the conversation, because beta threshold compaction then invalidates it and it is re-cached with every summary. Ending the system prompt with its own `cache_control` breakpoint prevents this through any number of compaction events in the conversation.